Refilwe Aziz is debugging an odd answer that Claude Code gave a colleague. She has been dumping raw API bodies to a folder, but she can't easily tell which saved request produced which response, or where that response appears in the session transcript.

The setting she uses is `OTEL_LOG_RAW_API_BODIES=file:<dir>`, which writes raw request and response bodies to a directory. Claude Code 2.1.274 improved that output. It now includes a new `index.jsonl` file, and events carry `request_body_id` and `message.id` attributes. Together these link each response to its request file and to its transcript message.

After updating to 2.1.274 and keeping the same setting, Refilwe can start from the response she cares about and follow those links back to the exact request file and the matching transcript message.